# Briefing: the journal-entry skill in Anthropic's finance plugin

Anthropic's GitHub repository anthropics/knowledge-work-plugins includes a finance and accounting plugin, designed primarily for Cowork, Anthropic's agentic desktop application, and also usable in Claude Code. One of its skills, journal-entry, prepares journal entries with proper debits, credits, supporting detail and review documentation.

**Intended uses.** The skill is meant for four kinds of work: booking month-end accruals (accounts payable, payroll, prepaid), recording depreciation or amortization, posting revenue recognition or deferred revenue adjustments, and documenting an entry for audit review.

**Limits.** The skill states that it assists with journal entry workflows but does not provide financial advice. In its words, "All entries should be reviewed by qualified financial professionals before posting."

**Invocation.** The skill gives its usage as:

```
/je <type> <period>
```

The `type` argument takes one of five values: `ap-accrual`, `fixed-assets`, `prepaid`, `payroll` or `revenue`. The `period` argument is the accounting period, and the skill's examples show a month (`2024-12`), a quarter (`2024-Q4`) and a year (`2024`). A payroll entry for December 2024 would therefore be requested as `/je payroll 2024-12`.

**Procedure.** Whichever type is chosen, the skill directs Claude through the same five steps in order:

1. Gather source data.
2. Calculate the entry.
3. Generate the journal entry.
4. Run the review checklist.
5. Provide the output.

The calculation step branches by entry type, with separate instructions for each of the five types on what to consult and which accounts to debit and credit.